**Q: Where do I see how my plugin submission to Anthropic's directory is going? I pushed a couple of updates and can't tell which ones were checked.**

Open the developer portal at claude.ai/directory/manage, go to **Submissions**, and open your plugin. The plugin's page has a **Versions** tab that lists every commit the directory has scanned, each with the result of its checks, so you can match your pushes against that list. If the newest version isn't live in the directory, the plugin's page tells you why. The checks behind each result are validation against the directory's rules and a security scan.